Four strings, `"system_prompt"`, `"skill"`, `"tools"` and `"code"`, make up the full set of choices for one key in a variant's metadata for the claude-api skill's eval report. A variant is one version of the Claude app, kept in `baseline` or `v<N>`. The key is `target`, and it lives in `summary.json` together with `description`, `label` and `suspicious`. The file as a whole is optional.